Sofia has just finished a server for a language school's class rosters. Her plan is to plug it into Claude and guess from whatever error appears whether the fault lies in her login code, her message handling, or her tool definitions.

A better first step is the MCP Inspector, a tool for checking MCP (Model Context Protocol) servers, described at https://modelcontextprotocol.io/docs/tools/inspector. Developers should use it before connecting a server to Claude, for three jobs: verifying protocol compliance, exercising the server's auth flow, and inspecting its tool schemas. Those jobs line up with Sofia's three suspects. With her server running, she points the Inspector at its URL, works through sign-in, and reads the schema of each roster tool. After that she adds the server to Claude as a custom connector, by its URL, to test it against the real client.